A text adventure game keeps one story running for weeks. While debugging a forgotten plot point, the developer opens the saved history and finds four separate summaries scattered through it. Which one describes what the model currently works from?

The game uses threshold compaction, a beta feature of the Claude Messages API enabled by a `compact_20260112` edit and the `compact-2026-01-12` header. It summarizes older context when input tokens reach a threshold, 150,000 by default, and returns the summary in a `compaction` block. A long-running conversation can be compacted several times, so several blocks are normal. The last one reflects the final state of the prompt: its summary replaces the content that came before it. The developer should therefore inspect the fourth `compaction` block, along with the messages after it, to see whether the plot point survived.